A game developer at a small studio wants to let players join video meetings from inside a virtual showroom, and she needs a quick overview of what Zoom has written for her engine before she reads it all. The Zoom plugin, a Claude plugin for planning, building and debugging Zoom integrations, has a file for this called "Unreal Reference Map". It lives in Anthropic's knowledge-work-plugins GitHub repository at this path:

```
partner-built/zoom-plugin/skills/meeting-sdk/unreal/references/unreal-reference-map.md
```

The file belongs to the plugin's `meeting-sdk/unreal` skill and summarizes Zoom's Meeting SDK for Unreal documentation and API reference. It links the two places it draws on:

- Docs: https://developers.zoom.us/docs/meeting-sdk/unreal/
- API Reference: https://marketplacefront.zoom.us/sdk/meeting/unreal/MSDKUnrealSDKreferencedocs.html

She can read the short map first for coverage counts, the traits of the reference and the drift signals to watch, then open those links for detail.